**Encoding the adoption gates of a Claude cost search in Python**

When a team uses an eval to make a Claude-powered app cheaper, every candidate change (a prompt edit, an effort cut or a model swap) faces three adoption gates: quality band, cost margin and mechanism. The function below is ordinary application code with no SDK calls, and its thresholds are illustrative. The incumbent is the configuration currently in use.

```python
# Registered before round 1; illustrative values
QUALITY_BAND = 0.02
COST_MARGIN = 0.05

def adopt(incumbent, candidate, mechanism_observed):
    quality_ok = abs(candidate["heldout_score"]
                     - incumbent["heldout_score"]) <= QUALITY_BAND
    cost_ok = candidate["cost"] < incumbent["cost"] * (1 - COST_MARGIN)
    return quality_ok and cost_ok and mechanism_observed
```

The thresholds are constants because the gates are registered before round 1. A band picked after the scores arrive does not count.

`quality_ok` reads the held-out score and requires it to sit within the named band of the incumbent's score.

`cost_ok` uses a strict comparison. A candidate that is a little cheaper but stays inside the margin fails, and both cost figures have to be computed at the pricing basis the team stated, for example cache-adjusted or flat.

`mechanism_observed` is true only when the predicted cause of the saving shows up in the measurements. If the proposal said "this edit removes duplicate lookups", the runs must contain fewer tool calls. A smaller bill alone does not set the flag.

The final `and` allows no partial credit, so two passes out of three is a rejection. A cost tie with the predicted mechanism present returns `False`, because the edit didn't bite. A cost win produced by some other mechanism returns `False` as well.